A support engineer at a software startup gets a complaint that the team's bot stayed silent, yet the server answered Zoom with a success status. The explanation is the order of work in the Zoom Team Chat chatbot example from the Zoom plugin (`anthropics/knowledge-work-plugins`), which her bot copies.

Both `handleBotNotification` (slash commands and direct messages) and `handleButtonClick` (button clicks) respond to Zoom immediately. Only after that do they process the command or click, asynchronously and inside a try/catch.

```javascript
// Respond immediately
res.status(200).json({ success: true });

// Process command asynchronously
try {
  // choose and send the reply
} catch (error) {
  console.error('Error processing command:', error);
}
```

The HTTP 200 has already gone out when processing starts, so a later failure is logged and does not change that response. She should search the server log for "Error processing command:" or, for clicks, "Error processing button click:".